Payload format, credentials and API version are the three things an ordinary cURL call tells the Claude API through headers. The format goes in `Content-Type` as `application/json`, the key goes in `x-api-key`, and the version `2026-10-21` goes in `anthropic-version`.

```bash
curl https://api.anthropic.com/v1/messages \
  -H "Content-Type: application/json" \
  -H "x-api-key: $ANTHROPIC_API_KEY" \
  -H "anthropic-version: 2026-10-21" \
  -d '{"model":"claude-opus-5-6","max_tokens":16000,"messages":[{"role":"user","content":"Name three rivers in Spain."}]}'
```

Only two situations call for more. A beta feature requires `anthropic-beta`, and a key scoped to the whole organization requires `anthropic-workspace-id`, except on Admin API requests, which refuse it.